**`match block.type` in the quiet-agent loop (Python)**

`match block.type` sorts the blocks of `response.content` in Anthropic's Python example of reminding a quiet Claude agent, a beta pattern that requests thinking `display: "updates"`. Non-empty text is printed as is. Non-empty thinking is a progress update and is printed behind an `[update]` prefix. Each of these cases sets `spoke = True`. The `tool_use` case builds a tool result and leaves `spoke` alone.

```python
spoke = False
for block in response.content:
    match block.type:
        case "text" if block.text:
            print(block.text)
            spoke = True
        case "thinking" if block.thinking:
            print(f"[update] {block.thinking}")
            spoke = True
        case "tool_use":
            ...  # build the tool_result
```